`build_dynamic_context`, found in each role's `prompt.py` in the anthropics/commerce-agents reference agents, assembles the per-request context: profile, cart, memory facts, page and store context. That context sits in a system message after the user's message, inside the same fence (labeled wrapper) that holds third-party content. Backend context blocks have their own cap. A second bound comes from `clamp_limit` in `commerce_common/execution.py`, which clamps a result count supplied by the model to `max_search_results`.